Orchestration patterns and endpoint path names are kept in different places in the rest-api skill of the Zoom plugin in Anthropic's knowledge-work-plugins repository. For patterns, the guidance is to use the `../examples/` folder, with the warning that it is "not" to be used "as the canonical source of path names." For discovering which Zoom AI Companion API endpoints exist and listing them, the file to use is the reference `ai-companion.md`, which gives this guidance.